**Q: I've used the Anthropic Terraform provider for a while. In the Claude Tag Slack workspace data source, `sources.model.slack_workspace.slack_workspace_id` is Slack's own workspace ID, isn't it?**

It isn't. In `anthropic_beta_claude_tag_slack_workspace`, both `sources.model.slack_workspace` and `sources.reply_mode.slack_workspace` hold a read-only String `slack_workspace_id` that is the workspace's identifier starting with `slws_`. That is the same prefix as the data source's own `id`. These attributes sit under `sources`, which names the settings level each setting's value comes from.

The name appears in another place with a different meaning: `find_one_by.slack_workspace_id` takes Slack's identifier for a workspace, as in the workspace object's `slack.workspace_id`, and not its `id`. Under `sources`, expect the `slws_` form.